**I thought the `ant` CLI's sign-in can't work unless a browser is installed on the same box. Do I have to give up on it for my remote development host?**

It works there too. Add `--no-browser`, which is made for remote hosts and any other environment without a local browser:

```bash
ant auth login --no-browser
```

With this flag, Anthropic's `ant` CLI prints the authorize URL for the Claude Console OAuth flow. Complete the flow at that URL, then paste the returned code back into the terminal where the command is waiting.

You are still performing an interactive sign-in, because a person has to paste the code. For non-interactive workloads such as CI, servers and containers, use Workload Identity Federation instead.